Beatriz, a research programmer, automates her lab's project tracking in Python. Her agent can reach Slack, GitHub and Jira through a big tool catalog, and she wants to tell it so once, in configuration, rather than in every request.

The Python Claude Agent SDK takes that hint through `system_prompt` on `ClaudeAgentOptions`. It helps tool search, the mechanism that defers tool definitions until the agent looks for them, by telling the agent which categories of tools are out there:

```python
from claude_agent_sdk import ClaudeAgentOptions

options = ClaudeAgentOptions(
    system_prompt={
        "type": "preset",
        "preset": "claude_code",
        "append": "You can search for tools to interact with Slack, GitHub, and Jira.",
    }
)
```

She then passes `options=options` to `query()`. The `append` key adds her sentence to the `claude_code` preset's prompt, so the preset itself isn't replaced.